**Does a Claude Enterprise MCP tunnel replay a call that was cut off?**

*I believed that the tunnel would quietly resend anything that got interrupted. Can I rely on that?*

No. When a call fails this way, the member or Claude has to send it again.

Interruptions are a normal part of operation. The tunnel client's connections close routinely, at any time of day, and any call in progress at that moment can fail. The longer a call runs, the greater its risk.

For that reason, build long-running tools on your MCP server so that they're safe to call more than once. A tool that imports a batch of records, for example, should produce the same result when the same import arrives a second time.